`EnvironmentCreateParams` and `AgentCreateParams` are both create-request types for Claude Managed Agents (beta), but the Anthropic Rust SDK constructs them differently. The environment type takes its name directly in `new(...)`. The agent type goes through `builder()`, sets `name` and `model`, and calls `.build()`; `.system(...)` and `.add_tool(...)` are chained afterwards. Here `toolset` is an agent toolset value prepared earlier.

```rust
let env_params = EnvironmentCreateParams::new("my-dev-env");

let agent_params = AgentCreateParams::builder()
    .name("Coding Assistant")
    .model("claude-opus-5-6")
    .build()
    .system("You are a helpful coding assistant.")
    .add_tool(toolset);
```